An admin who switches off usage credits in a Claude organization and expects charges for automated pull request fixes to end will still be billed. The feature behind those charges is Claude Code's PR Steward, whose billing carries on while usage credits are turned off. To control the cost, set a limit: the **PR Steward** row under **Services** on the **Usage** page holds the monthly limit, and a repository's **Edit** dialog on the **Claude Ship** page holds that repository's spend cap and monthly spend limit.